A freelance consultant who sets up tools for online stores needs to tell a client exactly what gets installed, and what it connects to, before recommending an AI support add-on.

For the Shopify Customer Support by Chatway plugin, the Claude marketplace page answers this under "What's included". There is one connector, named Chatway, which connects to mcp.chatway.app. Alongside it come six skills:

- chatway-ai-reply-assistant, for customer replies
- chatway-connect-channels, for linking messaging channels to an inbox
- chatway-customer-context, for a customer's history
- chatway-real-time-events, for Chatway MCP Events
- chatway-shopify-orders, for order, shipping and refund questions
- chatway-shopify-pre-purchase, for unresolved questions before a sale

The consultant can also note that the plugin works with Chatway conversations without direct access to live orders.